**API key authentication**

An API key is the alternative to signing in with the `ant` CLI when authenticating to the Claude API. Setup has two steps: create the key, then place it in an environment variable.

```bash
export ANTHROPIC_API_KEY="sk-ant-..."
```

The Claude SDK and the `ant` CLI both read `ANTHROPIC_API_KEY` automatically. The `export` applies to the current shell session only, so a new shell does not have the value.